**Routing rules and seat tiers for Claude Code in Claude for Government**

A routing rule and a seat tier are the two account prerequisites for each Claude Code user in Claude for Government. The routing rule must cover the user, and the seat tier must have at least one model enabled. Claude Code, which is in early access there, signs people in to the same accounts that the Claude for Government portal uses.